A support team that needs a professional reply for a customer, shaped to fit the situation, the customer relationship and the communication context, can have Claude write one with an Anthropic skill. That skill is named draft-response. It ships inside the customer-support plugin, which Anthropic publishes on GitHub in the repository anthropics/knowledge-work-plugins, and its definition lives in the file `customer-support/skills/draft-response/SKILL.md`.